Three people at a small game studio want the same Claude Code plugin for different reasons. Amara wants it wherever she works, Ben leads the engine repository and wants the whole team using it, and Chidi wants to try it in one project without affecting anyone else.

Claude Code's terminal installer offers a scope for each, shown when they run `/plugin install` with the plugin's name alone:

- **Install for you (user scope)** gives Amara the plugin in every project on her machine.
- **Install for all collaborators on this repository (project scope)** enables it for everyone who works in Ben's repository. The committed setting doesn't download the plugin, so each collaborator also runs `claude plugin install <name>@<marketplace> --scope project` once per clone.
- **Install for you, in this repo only (local scope)** gives Chidi the plugin in that repository only.